Picture a weekly cron firing whose agent writes a report and then emails it. The email might suggest a plain instruction, but the report is still an artifact that a grader can score. In Claude Managed Agents (beta), scheduled deployments follow the same default as sessions here: one deliverable per run, whether a report, findings file, dataset or PR, calls for an outcome with a starter rubric. The starting event to place in `initial_events` is therefore `user.define_outcome`.